**Match guards on `evaluated_permission` (Claude Managed Agents, Rust SDK)**

A guard on `call.evaluated_permission` selects the tool calls that Claude Managed Agents (beta) has paused for approval, and the others drop to `_ => {}`. Here `approve` is your function, which asks a person or applies your own rule, and `confirm` is your helper that sends `user_tool_confirmation`. Deny when nobody is watching the run, and never allow every paused call.

```rust
use anthropic::types::beta::sessions::events::{
    BetaManagedAgentsAgentEvaluatedPermission as Permission,
    BetaManagedAgentsStreamSessionEvents as Event,
};

match event {
    Event::AgentToolUse(call) if call.evaluated_permission == Some(Permission::Ask) => {
        confirm(&call.id, approve(&call.name, &call.input)).await?;
    }
    _ => {}
}
```